**`expires_in` says 3600, yet my JWT library calls the Claude ID token expired after about ten minutes. Which one is wrong?**

Neither, because they describe different tokens. The `3600` is the 1-hour life of the access token. With signing in with Claude (a Beta Service), the ID token is a signed JWT with its own clock: it expires 10 minutes after issue. Its timing sits in its claims, where `iat` is the issue time, `exp` is the expiry time, and `nbf` is the time before which the token isn't valid. A further claim, `jti`, is the token's unique ID. Your library is doing the right thing by checking, since an app has to validate the ID token before it uses any claim from it.